**Q: I want my app to show, or hide, the text of Claude's thinking. I assumed `effort` in the Claude Agent SDK handled that. Does it?**

No, a different setting governs that. Extended thinking is what produces `thinking` blocks in the output. Whether your application receives the text of those blocks is controlled by the `display` field on `ThinkingConfig`, which exists in both the Python and TypeScript Agent SDKs.

The `effort` option does a different job: it trades latency and token cost for reasoning depth within each response, on models that support the parameter. Adjust `effort` when you want deeper or lighter reasoning, and adjust `display` on `ThinkingConfig` when the question is whether the thinking text reaches your code.